A family-history service runs an agent that opens census scans, parish registers and ship manifests through tools, one record at a time. Tracing one surname produces more text than Claude's context window holds, yet a birth date found in the tenth record still matters at the two-hundredth.

On Claude Platform, this calls for context editing paired with the memory tool. Context editing (in beta, header `context-management-2025-06-27`) can clear old tool results, which stops the history from outgrowing the window. The memory tool gives Claude files to write to, so names and dates can be stored there and looked up once the original records have been cleared. The same pattern suits an agent editing many files, which can maintain a summary of finished changes.

Claude Opus 5.6 and Claude Sonnet 5.6 get no API warning before clearing, so test that the details are saved in time.